**How large can a hosted Claude Code plugin zip be?**

A plugin zip served from your own server can be up to 256 MiB, and the server gets 120 seconds to respond. Claude Code follows at most five redirects to reach it. Each hop has to go to an `https://` address, with loopback, link-local and cloud-metadata hosts refused as targets. Exceeding any of these makes the download fail. They govern plugins whose marketplace entry uses the `archive` source.